A territory rep has a renewal conversation with a shaky customer on Tuesday and several quick introductory chats later in the week. Pages of detail on every short chat would bury the one call that matters most.

The weekly-prep-brief skill in the Common Room plugin scales research depth by priority. High-priority accounts are researched at full depth, and the skill identifies them as accounts that are large, have an open opportunity, or carry renewal risk. Lower-priority or short meetings get 3–4 bullets each.

In her week, the Tuesday customer carries renewal risk, so Claude is told to research that account at full depth. The quick introductory chats fall under short meetings and receive 3–4 bullets apiece, which keeps them in the brief without giving them equal space.